Marisol runs a small landscaping company with six employees, and while browsing add-ons for Claude she wondered whether any of them dealt with the phones her crew uses to talk to clients. She found Quo, which is listed as a plugin in the Claude marketplace. Its listing describes Quo as a next-generation business phone system that helps teams do three things: engage customers, collaborate internally, and scale communication with AI. The listing adds that this happens "without losing the personal touch." That description is the listing's own claim about the product. For Marisol, the relevant point is that Quo is a phone system for businesses, and the marketplace page offers an "Add to Claude" link for connecting it.